**From a session object to a subagent's live output**

*All I have in Python is `session`, a multiagent Claude Managed Agents session. What's the shortest route to watching a subagent write?*

List the session's threads, choose one that has a parent, and stream that thread with previews (event deltas) switched on. These calls belong to the Managed Agents beta:

```python
child_thread = next(
    thread
    for thread in client.beta.sessions.threads.list(session.id)
    if thread.parent_thread_id is not None
)

with client.beta.sessions.threads.events.stream(
    child_thread.id,
    session_id=session.id,
    event_deltas=["agent.message"],
) as stream:
    for event in stream:
        if event.type == "event_delta":
            print(event.delta.content.text, end="")
        elif event.type == "session.thread_status_idle":
            break
```

The thread ID is positional, and the session ID goes in `session_id`. Timing matters: a connection opened after a model request has started gets no deltas for that in-flight event. This short loop shows only previews, so render the buffered `agent.message` when you need the authoritative text.